**Q: I'm reading through older Claude Code workflows. What did typing `/t` in a prompt do, and why did `sed` count as auto-allowed in acceptEdits mode?**

The two behaviours came from neighbouring releases. Claude Code 1.0.115 let users type `/t` in a prompt to temporarily disable thinking mode. The same release improved the thinking mode display with enhanced visual effects.

As for `sed`, Claude Code 1.0.117 added it to the auto-allowed commands in acceptEdits mode. The changelog ties that allowance to acceptEdits mode specifically.